# Worked example: untangling a login flow in the Claude Code VS Code extension

Priya is working through a complicated login flow with the chat panel of the Claude Code VS Code extension. She types `/model` in the prompt box to open the model picker, which she could also have opened by clicking the current model's name. Her model supports the **Effort** control, so she selects `max`. That level lasts only for this session; any other level would have become her default for that model.

She asks Claude to trace the flow. While Claude works, she selects ten lines in `auth.js` and sends "Explain this branch next." A prompt sent while Claude is busy is queued. She then selects code in another file, but the queued message still carries the `auth.js` selection that she had when she sent it.

Tool calls and results now fill the panel. Priya types `/` and selects **Focus view**, which collapses tool calls, results, and thinking into rows that she can expand.

A small question comes up that she does not want in the conversation, so she types:

```text
/btw what does the second argument in this call do?
```

The `/btw` command asks a side question without adding to the conversation.

Finally she requests a flowchart. Claude writes it in Mermaid, a text format for diagrams, and it shows up as code. Her extension is newer than 2.1.334, the minimum version for diagrams, so she turns on the **New Look** setting to see the flowchart as a drawing.